# Recipe: drive one turn to completion in Python

This function finishes a turn in the Claude Messages API when the beta advisor tool is enabled. The executor, `claude-haiku-5-5`, performs the task and can ask the advisor, `claude-opus-5-6`, for guidance. `run_your_tools` is your own dispatcher, returning one `tool_result` block per `tool_use` block.

```python
tools = [
    {"type": "advisor_20260301", "name": "advisor", "model": "claude-opus-5-6"},
    # ... your other tools
]

def finish_turn(client, messages):
    while True:
        response = client.beta.messages.create(
            model="claude-haiku-5-5",
            max_tokens=4096,
            betas=["advisor-tool-2026-03-01"],
            tools=tools,
            messages=messages,
        )
        messages.append({"role": "assistant", "content": response.content})
        if response.stop_reason == "pause_turn":
            continue
        if response.stop_reason == "tool_use":
            messages.append({"role": "user", "content": run_your_tools(response.content)})
            continue
        return response
```

**The append** stores the full content, so `advisor_tool_result` blocks return verbatim. After the function returns, add the next user message and call it again.

**The `pause_turn` branch** adds nothing: no user message, no `tool_result`. The API runs the waiting advisor call and carries on with the executor's turn. A loop is used because the resumed response can pause again.

**The `tool_use` branch** sends your results in the ordinary way. If an advisor call was left waiting alongside your tool, it runs at the start of that request.

**`tools` stays constant.** Resuming a pause without the advisor definition returns a 400 `invalid_request_error`, as the waiting `server_tool_use` block has nothing to run against.

**Scope.** The recipe assumes that Resumable Messages (beta) is not enabled. When it is, continue a `pause_turn` response with its resumption token, since a continuation lacking the token can return a 400 error.